**Question:** Ticket classifier on the Claude API, eval built. How do I find out whether my grader hands out passes too easily?

**Answer:** Give it something that deserves to fail and watch what happens. This is a null baseline, and it takes one of three forms: empty output, one constant answer for every case, or the majority class, meaning whichever label is most common in your set. Send it through the whole pipeline, not just the scoring function. A null that doesn't fail means the grader is too lenient.

Run an oracle alongside it: the reference answers, which should score near 100%. The two runs take minutes in total and catch most wiring bugs before a full pass gets spent on them.